Adopters scroll past dull descriptions, so an animal shelter's site drafts four bios per pet in a single call and lets volunteers choose one. The OpenAI SDK code does this with `n` set to 4. Pointed at the Claude API, the same call comes back as a 400 error.

Anthropic's OpenAI SDK compatibility layer produces one completion per request. The `n` field must be exactly 1, any other value returns a 400 error, and `choices[]` in the response always has a length of 1. To collect four drafts, the developer sends four requests with the OpenAI Python client (`client`, configured with `base_url="https://api.anthropic.com/v1/"`):

```python
bios = []
for _ in range(4):
    response = client.chat.completions.create(
        model="claude-opus-5-6",
        messages=[{"role": "user", "content": "Write a bio for a shy beagle."}],
    )
    bios.append(response.choices[0].message.content)
```

Those requests fall under the standard rate limits for the `/v1/messages` endpoint.